Kwame's travel-planning server asks the client's model about the weather in Paris and London and offers a `get_weather` tool. The reply contains no prose, and his code handles only the first item, so London never gets looked up.

In Model Context Protocol (MCP) sampling, the `CreateMessageResult` returned for `sampling/createMessage` signals a tool request with `"stopReason": "toolUse"`, and its `content` array can carry several calls:

```json
{
  "role": "assistant",
  "content": [
    {"type": "tool_use", "id": "call_abc123", "name": "get_weather", "input": {"city": "Paris"}},
    {"type": "tool_use", "id": "call_def456", "name": "get_weather", "input": {"city": "London"}}
  ],
  "model": "claude-3-sonnet-20240307",
  "stopReason": "toolUse"
}
```

Each `tool_use` block has its own `id`, `name` and `input`, so Kwame should loop over the whole array. `CreateMessageResult` is deprecated as of protocol version 2026-07-28 (SEP-2577) and stays in the specification for at least twelve months.